Turning a Claude API request or response object into a hash, JSON or YAML needs no custom serializer in Ruby. The Anthropic Ruby SDK gives these objects helpers that include `#to_h`, `#deep_to_h`, `#to_json` and `#to_yaml`, and it pretty-prints instances and classes alike.

```ruby
param = Anthropic::MessageParam.new(role: "user", content: "Name three rivers.")
puts(param.to_yaml)
```

The helpers are available on what you send and on what comes back, because all parameter and response objects share one parent class: `Anthropic::Internal::Type::BaseModel`.